**itinovo CRM (Claude marketplace plugin)**

itinovo CRM is a plugin listed in the Claude marketplace. It is built around itinovo, a CRM made for travel agencies, tour operators and DMCs, and it lets a user work on that CRM by talking to Claude. The tasks named in its listing range from drafting quotes and loading suppliers' price lists to reviewing the week's departures.